A literacy specialist wants a compare-and-contrast organizer to fit on one page and considers shrinking the blank rows, although students must write full sentences in them.

On the Word path of the `k12-lesson-differentiation` skill (anthropics/k12-teacher-skills), where a renderer builds documents from `differentiation.json`, empty table cells count as writing space. They get a grade-banded minimum height automatically, meaning a minimum that depends on the grade level. A `table` block has an optional field, `empty_row_height_pt`, and the skill says not to set it below about 70pt for prose rows. For her organizer, the field can be omitted or set at or above that level:

```json
{"type": "table", "headers": ["Story A", "Story B"], "rows": [["", ""]], "empty_row_height_pt": 70}
```